# From Posture to Draft: The Order of Events in Send Mode

Anthropic's `claude-for-legal` repository contains the `ip-legal` plugin, and its `/ip-legal:cease-desist --send` command prepares a cease-and-desist (C&D) letter in numbered steps. Steps 1 to 4 identify the right, the conduct, the relationship and the demand. The stretch between those steps and the draft runs as follows.

**Step 5, first reading.** The skill has Claude open the practice profile, the file that records the team's enforcement settings, and look under `## Enforcement posture` for `Default posture:`. The letter will be calibrated as aggressive, measured or conservative accordingly, unless the matter's `matter.md` holds an override, which wins over the default.

**Step 5, second reading.** Three more profile entries are consulted: `When we send a C&D`, `When we send a soft letter first` and `When we just file`. Should the facts fit a soft letter or a direct filing, Claude is to raise that ahead of any drafting:

> "Per your enforcement posture, this pattern matches [soft letter / filing]. Do you still want a C&D, or would you prefer [alternative]?"

**Step 5.5, research.** Counterparty diligence comes next and is mandatory whatever the apparent size of the recipient. The skill's stated reason is that each C&D assertion brings declaratory-judgment (DJ), fee-shifting and bad-faith exposure that depends on who receives it.

**Step 5.5, presentation.** The results appear as a single short memo in the chat. Its seven items are legal entity, size and resources, IP portfolio, litigation history, counsel, DJ-plaintiff risk and relationship risk. The memo names any automatic escalations triggered and finishes with questions for the user to confirm.

**Step 6.** Drafting begins only after the user has seen the diligence and confirmed the wish to go ahead.